**Descrybe Legal Engine: An Introduction**

Descrybe Legal Engine is a plugin listed in the Claude marketplace on claude.com. Its listing carries the tagline "Ground your work in clean, structured U.S. primary law." The plugin's Descrybe Connector gives Claude access to legal research tools for working with primary law, and the materials that the listing names are cases, statutes and regulations.

Research often starts with a question before any case is in view. According to the listing, the Descrybe Connector can help analyze a research question, and one of its tools is named `analyze_legal_question`.

For case law, the listing describes two ways to search. The first is by legal concept, where the researcher looks for cases about an idea. The second is by exact wording, where the researcher looks for cases that contain particular language. Two tool names line up with these approaches: `search_cases_by_concept` for concepts and `search_case_text` for wording.

The connector is not limited to cases. The listing states that it can also search statutes and regulations, and the tool list includes `search_laws_and_rules`.

These four tools cover the opening stage of research with the Descrybe Connector:

- `analyze_legal_question` relates to analyzing the research question.
- `search_cases_by_concept` relates to finding cases by legal concept.
- `search_case_text` relates to finding cases by exact wording.
- `search_laws_and_rules` relates to searching statutes and regulations.